Three hundred lines of hand-written Python keep a restaurant-reservation bot alive: send a request, read Claude's tool calls, drive the browser, format results, repeat. Its maintainer would rather spend her time on booking logic than on this cycle.

The Python and TypeScript SDKs offer a browser toolset class, currently in beta, for the browser use tool (`browser_toolset_20260801`). With it, the SDK runs the loop and also runs the checks that she configures. What she supplies is a driver, the piece that operates the browser. She has two ways to get one: start from a partner's driver, or write her own in Python or TypeScript. In both cases the browser runs on her side, since nothing executes on Anthropic's. Handling the tool calls directly through the Messages API remains possible if she prefers to keep her own loop.